**`"budget": null` in each SDK**

`"budget": null` removes the cost cap from a Claude Managed Agents (beta) session that was created with a budget. Each SDK and the CLI write that null in their own way when updating the session:

| SDK | Syntax |
| --- | --- |
| Python | `budget=None` |
| TypeScript | `budget: null` |
| Ruby | `budget: nil` |
| Go | `Budget: param.NullStruct[anthropic.BetaManagedAgentsBudgetLimitParam]()` |
| Java | `.budget(Optional.empty())` |
| C# | `Budget = null` |
| PHP | `requestOptions: ['extraBodyParams' => ['budget' => null]]` |
| CLI | `--budget null` |
| Rust | `.budget(Nullable::Null)` |

The removal cannot be undone on that session.